An HR partner supporting a finance department was surprised when the controller asked for headcount plans, training records and accountants' credentials ahead of the audit. She had assumed internal controls meant approvals and reconciliations.

The request fits the audit-support skill in Anthropic's finance plugin. That skill treats financial reporting competence, covering staffing, training and qualifications, as an entity-level control: a broad control that operates at the organizational level and affects multiple processes. The period-end financial reporting process is another of its examples, and it names close procedures and GAAP compliance reviews as part of that process. The HR partner's records support the competence item, while the controller's close procedures and GAAP reviews cover the period-end item. Because the skill assists with SOX compliance without giving audit or legal advice, qualified financial professionals should review the final assessment.